A freelance developer hired by a chain of climbing gyms is about to quote hours for moving the safety data from their Claude-powered membership assistant into the gyms' own Amazon S3 bucket. First she needs to know whether the client's Anthropic organization can use the feature at all.

The feature is customer-owned storage, which belongs to Enterprise Frontier Safeguards (beta), and access to that program is a prerequisite. The answer is on the Programs page in the Claude Console, at https://platform.claude.com/settings/programs. When an organization has access, Enterprise Frontier Safeguards is shown on that page with a **Configure** button.

If the button is there, the access requirement is met. The remaining prerequisites are an Organization Admin, a cloud account for the bucket, and no automation that deletes the bucket, its key, or the roles.